**Parallel tool use on the Claude API: default and off switch**

Parallel tool use means that Claude might call several tools in a single Messages API response, which then contains several `tool_use` blocks (one per call). It is on by default. Setting `disable_parallel_tool_use: true` inside `tool_choice` turns it off, and with the `auto` type Claude then calls at most one tool in each response.

```json
{
  "tool_choice": { "type": "auto", "disable_parallel_tool_use": true }
}
```